**Q: Why does the Expert Discernment exercise make me use a topic I already know? Wouldn't I learn more from asking Claude about something new?**

The exercise trains evaluation, and your existing knowledge is the point of it. In Claude Academy's AI Fluency Framework Foundations course, Expert Discernment has you assess three explanations from Claude in a domain where you have expertise, so that you recognize how that knowledge enhances your ability to critically assess AI outputs. Its reflection step, held with Claude in the same chat, asks how someone without your expertise might struggle to discern the quality of those explanations. It also asks what specific knowledge let you identify strengths or weaknesses, and what the experience teaches you about the relationship between domain knowledge and effective Discernment.